Ramp Router is designed so that a business's integration stays the same as AI models change. Its Claude Marketplace listing says that businesses can try new supported models and update their model choices without rebuilding their application. They keep the single integration that they already have and choose the options that work best for them.